**Q: How do I stop the model from seeing the skills and commands that ship with Claude Code?**

Use the `disableBundledSkills` setting, or the `CLAUDE_CODE_DISABLE_BUNDLED_SKILLS` environment variable if that suits your setup better. Both were added in Claude Code 2.1.169 on June 8, 2026.

The name mentions only skills, but the reach is wider. These controls hide three things from the model: bundled skills, workflows and built-in slash commands. Consider that before switching it on, since a model that can't see a built-in slash command loses it along with the bundled skills. Safe mode (`--safe-mode`) is a different tool, which disables your own customizations such as CLAUDE.md, plugins and hooks for troubleshooting.